A novel-editing app lets authors paste in many chapters at once. Its developer limits submissions by word count, a rough proxy for what Claude can take in and for how much traffic the account may send.

Claude's token counting endpoint measures the input before it is sent, which serves both goals. The count helps keep prompts within the model's context window, and checking it ahead of a request helps the app stay within its usage tier's rate limits. In Python:

```python
response = client.messages.count_tokens(
    model="claude-opus-5-6",
    messages=[{"role": "user", "content": manuscript}],
)
print(response.json())
```

The app compares `input_tokens` with the context window of Claude Opus 5.6 and trims chapters if needed, or delays the request when it is near its limits. The count is an estimate that might differ from actual usage by a small amount, so some margin helps.